Devin volunteers as treasurer for a community garden and has a grant application to complete. The form is a PDF with many fields, and last year he typed two answers into the wrong boxes without noticing.

Anthropic's PDF Viewer plugin, hosted in the anthropics/knowledge-work-plugins GitHub repository, has a command for this job:

```
/pdf-viewer:fill-form
```

It fills PDF form fields interactively. Completion is guided and goes field by field, so Devin deals with one entry at a time. A live preview in the interactive viewer shows the form as it is filled, which lets him see where each answer has landed on the page. Once the application looks right, he can export the PDF by downloading it from the viewer toolbar.